**Q: Does the Common Room contact-research skill pull in details about my own company on every lookup?**

No. The skill calls those details "company context", meaning what your company sells and who it sells to (its ICP, or ideal customer profile). It tells Claude to load that context only when a step uses it for fit, ICP or positioning, and not for plain lookups. When it is needed, the first place to check is `Me.company`, which gives the company's name, domains and a summary. If that is empty, Claude is to look the company up as an Organization in Common Room, then search the web. If neither helps, it asks you, once per session.